**Q: I ran a bunch of scripted jobs with `claude -p`, and none of them show up when I open the `--resume` list. I'm sure they used to. Bug?**

It was a deliberate change, not a bug. Claude Code 2.1.90, released April 1, 2026, changed the `--resume` picker, the list from which you select an earlier session, so that it no longer showed sessions created by `claude -p` (print mode) or by SDK invocations.

Your memory fits versions before 2.1.90, since those sessions were dropped from the list only with that release. The change was about which sessions the picker displays, and it covered both your scripted `-p` runs and any sessions started through an SDK.